**Q: I'd like a log line each time our PHP backend hands a refused Claude request to a backup model, including which one. Is there a hook?**

A: Yes. `RefusalFallbackMiddleware`, the PHP SDK's client-side refusal fallback (beta), has an `onFallback` option. It's unset by default. When you provide it, the middleware calls it before each retry with three things: the refused message, the fallback entry about to be applied, and that entry's index in your list. The entry and index identify the backup model for your log line. No other Claude SDK has `onFallback`.

For the state object, PHP gives you two routes. Create it with `new BetaFallbackState()`, then either pass it as the `fallbackState` request option or hand it to the constructor as `state`.